The `code-standards` skill in the example `code-quality` plugin (plugin-structure skill, plugin-dev plugin, anthropics/claude-plugins-official) sets documentation requirements at two levels. Every function must include a purpose description, parameter descriptions with types and a return value description with its type, and public functions also need example usage. Every module must include its purpose, a public API overview, usage examples and its dependencies.